# How to verify an unattended time limit on a Claude Desktop SSH host

In a Claude Desktop SSH remote session, the Claude Code engine runs on the host under a remote server. On a Linux host, root can set a limit, shorter than the default 30 days, on how long remote servers and their engines run with no connection. The limit lives in `/etc/claude-desktop-ssh/settings.json`, for example as `{"unattendedLimitMinutes": 60}`, and requires Claude Desktop 6.6395.0 or later on each device that connects.

**1. Connect and wait.** Connect to the host once from Claude Desktop, then let a minute pass.

**2. Read the logs.** As the SSH user, run this in a terminal on the host:

```bash
for log in ~/.claude/remote/run/*/remote-server.log; do echo "$log"; grep '\[Server\].*claude-desktop-ssh/settings.json' "$log" | tail -n 1; done
```

You get one result for every device that has connected: the most recent line that its remote server wrote about the settings file. Disregard any line that was logged before you wrote the file.

**3. Interpret each result.**

- `sets an unattended limit of 60 minutes` confirms that the limit applies to that device.
- `can't be used` tells you that the settings file needs fixing. Remote servers on the host start no new engines until root corrects it.
- `No unattended limit is set` calls for two checks: that the file exists, and that it contains the key `unattendedLimitMinutes` with exactly that spelling.

**4. Look at the user's side.** On a host with a time limit, a session opens with a notice such as "This host stops Claude Code after 1 hour when no one is connected."